**Q: We're a HIPAA customer on Claude Enterprise. Since survey answers go to our own admins, can staff include patient details when describing their work?**

They shouldn't. Regulated customers, HIPAA customers included, should keep regulated data such as protected health information (PHI) out of survey responses. It's true that answers to Claude's in-product surveys go to your organization's admins and are treated as your organization's data, but the warning applies anyway. Three of the four default questions take written answers, so tell staff to describe their work without regulated details. Surveys are in beta for Enterprise plans, and organizations using customer-managed encryption keys (CMEK) can't use them during the beta.